An operations engineer at a furniture retailer is tidying the company's cloud account and finds an encryption key with an unfamiliar name. A cleanup script has flagged it for deletion. It turns out to be the key attached to the retailer's product-advice assistant on Claude Platform. He assumes Anthropic could restore things if something broke.

Anthropic could not. The key is part of customer-managed encryption keys (CMEK), in which Anthropic encrypts certain data at rest with a key held in the customer's own AWS KMS, Google Cloud KMS, or Azure Key Vault. If that key is deleted, Anthropic can't recover the data it protects. Substituting a fresh key is no fix, since an attached key can't be replaced. The engineer should take this key off the deletion list and exclude it from future cleanup runs.